Claude Code self-hosted environments, which Anthropic announced in public beta on August 6, 2026, accept sessions started from the web, mobile, desktop or a routine. Whichever of these four starting points is used, the session runs inside the organization's own network, where it sits next to the organization's internal services, toolchains and security controls.